Who sat down with Dario and Daniela Amodei at Anthropic's Code w/ Claude event, and can I still watch it if I missed it?

Ami Vora moderated that session, which was titled "A conversation with Dario Amodei & Daniela Amodei." It was part of Code w/ Claude 2026 San Francisco, and it was recorded at the event. You can replay it on claude.com, where the session has its own page with a "Watch recording" option: https://claude.com/code-with-claude/session/a-conversation-with-dario-amodei-daniela-amodei. The conversation belongs to a wider set of replayable material from Code w/ Claude 2026 San Francisco, which claude.com describes as "Keynotes, demos, and conversations with the teams behind Claude."